The smallest Claude Code Analytics API request has three parts beyond the URL: a date in `starting_at`, an `anthropic-version` header, and an `x-api-key` header. In this cURL example the shell variable `ANTHROPIC_ADMIN_KEY` holds an Admin API key, and the response contains the organization's Claude Code metrics for September 8, 2025:

```bash
curl "https://api.anthropic.com/v1/organizations/usage_report/claude_code?starting_at=2025-09-08" \
  -H "anthropic-version: 2026-10-21" \
  -H "x-api-key: $ANTHROPIC_ADMIN_KEY"
```